An internal IT help desk bot runs on Microsoft Foundry. Its developer wants Claude to look up fixes only on vendor sites, and she has read that an agent toolset can hold such a list.

The feature she needs is web domain restrictions, and on her platform the route is the Messages API. On Microsoft Foundry and on Claude Models on Google Cloud (Google managed), the feature is Available through the Messages API for all models. Managed Agents is not listed as a supported API for it on either of those two platforms.

She puts the vendor sites in `allowed_domains` on the `web_search` or `web_fetch` tool in each request. The Google Cloud names are easy to confuse: the Anthropic managed offering does list Managed Agents, in Beta, while the Google managed offering lists only the Messages API.